Two former classmates compare their workloads. One is a corporate finance analyst who researches competitors, builds models, and checks slide decks. The other works on deals at a bank, reading transaction paperwork and assembling pitches. Both ask which ready-made Claude setup suits them.

Anthropic announced a pre-built Cowork plugin for each on February 24, 2026; plugins turn Claude into specialized agents for a role or department. The Financial analysis plugin supports what Anthropic calls the baseline workflows every finance analyst needs, from market and competitive research to financial modeling and PowerPoint template creation and quality checking. That matches the analyst's job. The Investment banking plugin accelerates deal workflows, including reviewing transaction documents, building comparable company analyses, and preparing pitch materials, which is the banker's list of tasks.